**Q: Oops. I left the region on the default when connecting our EFS bucket and already hit Continue. Where's the edit button?**

That value can't be edited in place. The **Connect storage** dialog for Enterprise Frontier Safeguards (EFS, in beta) on Google Cloud collects three values: your project's number, a new bucket name that's unlikely to be in use, and the **Google Cloud region**, which starts at `us-east5`. Once you click **Continue**, the only way to change any of the three is to delete the storage destination, the Claude Console's name for Anthropic's record of your bucket, and connect it again.

On the second pass, pick a supported region that your `constraints/gcp.resourceLocations` policy allows, and recheck the project number and bucket name before you continue.